# What an eval run delivers in the claude-api skill

The build-eval workflow of the claude-api skill measures a Claude-powered application with three parts: input examples, a runner that sends each input through the app, and a grader. The runner records its results as rows in `results.jsonl`, but those rows are raw material. What a person reads is `report.html`, produced by one of the skill's two report builders. Raw JSON is never shown as the result, and an HTML index written by hand is not a substitute.

The two builders differ in scope. The full viewer, `build-report.mjs`, adds click-through transcripts, per-round diffs and trend charts. The lite builder, `build-report-lite.mjs`, writes a static page with a per-variant summary, a sortable per-case table and links to trace files. A variant is one version of the app under test, such as `baseline` or `v2`.

Both builders run under `node` or `bun`. On a machine with neither, the deliverable becomes a markdown table computed from `results.jsonl`, accompanied by the trace file paths. Its columns are the case, the split, and each variant's mean of the primary metric over the reps (repeated runs of a case) whose status was ok. These are the numbers that `trajectory/scores.tsv` would have held.

Results sometimes arrive in another shape. The field reference for that situation is the skill's `shared/evals/report/SCHEMA.md`. Writing a custom adapter is possible only with the full viewer.

A user may also ask for a view that the deliverable lacks, such as a chart, an on-page diff or a dashboard when the lite report is in use. That view is built as an additional page next to `report.html`, and the original report stays in place. Such pages are made on request and are not offered unprompted.